**Q: Where does the rating in the valuation part of an initiating-coverage report come from, and what has to appear with it?**

It comes from Task 3, the skill's earlier valuation step. In Task 5 (Report Assembly) of the initiating-coverage skill, in Anthropic's financial-services repository, Claude adds the heading 'Price Target and Recommendation', extracts the 'Price Target' section from Task 3's markdown file, and converts it to Word paragraphs.

Four things should be present: the final recommendation (BUY/HOLD/SELL), the price target with percentage upside, key catalysts and key risks.

The repository's README states that nothing in it constitutes investment advice. Its agents draft analyst work product for review by a qualified professional, and every output is staged for human sign-off.